**Worked example: reading a new model's scores as a biologist**

A computational biologist taking the Claude Academy course AI Fluency for Scientists (beta) sees that a new AI model has published benchmark scores. She wants to know whether the model is better at her work, which is mostly analyzing biology data.

She begins with the course's definition. A benchmark is a standard test that every model takes in the same form, made of a fixed set of tasks, correct answers decided in advance, and a score equal to the percentage of tasks answered correctly. A score covers only what the benchmark tests, so she checks that before trusting any number.

One published score is for LAB-Bench. It tests everyday biology research tasks through over 2,400 multiple-choice questions that involve reading papers and figures, database lookups, and DNA and protein sequences. Another is for BixBench, in which the model runs over 50 real biology data analyses and answers nearly 300 questions about the results. BixBench tests analyzing data, so it is nearer to what she does.

Neither score settles her question. As the course puts it, new models come out often and their public scores say little about a scientist's own work. She therefore builds her own benchmark, as the course has its learners do, which gives her a repeatable way to tell in minutes whether a new model is better at her tasks. She also decides in advance what she will do when one is.